An epidemiologist sees a handful of comparator trials in a forecast's working files and wants to know whether that is every matching study or only some of them. The count of matches is blank.

The blank is a signal. Anthropic's Clinical Trial Forecast skill (anthropics/life-sciences repository) builds a group search, meaning the list of trials for one group of registry queries, from web search when a run has no registry connector and no web fetch but may search the web. Such a search is recorded with these values:

```
"source": "web search"
"total": null
```

It also carries a note saying the list is incomplete. The `"total"` field normally holds the registry's total for the query. The skill states that web search alone cannot list a registry search completely, and this route records no total. The epidemiologist should read the list as partial.